**Q: I assumed listing effective spend limits in the Go SDK gives me the same `BetaSpendLimit` objects as the normal list, but my helper function rejects the type. What's going on?**

The two lists have different element types. In the Anthropic Go SDK, the beta method `client.Beta.Organization.SpendLimits.Effective.List` returns a `*pagination.PageCursor[anthropic.BetaSpendSummary]`, a page of spend summaries. A page of `anthropic.BetaSpendLimit` comes from `client.Beta.Organization.SpendLimits.List` instead.

```go
var query anthropic.BetaOrganizationSpendLimitEffectiveListParams
page, err := client.Beta.Organization.SpendLimits.Effective.List(ctx, query)
```

The effective list takes its own query type, `anthropic.BetaOrganizationSpendLimitEffectiveListParams`, and calls its own endpoint, GET /v1/organizations/spend_limits/effective. Write your helper against `BetaSpendSummary` for this call.